**Q: I keep seeing "extended thinking" mentioned for Claude. Is it just a setting that makes answers longer?**

No, answer length is not the point. Extended thinking is Claude's advanced reasoning feature, which you can enable in a Claude API request. It gives the model time to work through a complex problem before it generates the final response.

A good way to picture it is as Claude's "scratch paper". The working-out happens first, and you as the developer can see the reasoning that leads to the answer. That visibility helps with transparency, and the extra reasoning often results in better quality responses. It does come at a price: you pay for the thinking tokens, and the thinking adds latency.